**Why a whole red team can lose its CVP access at once**

If every penetration tester in a Claude Enterprise organization loses elevated cyber access right after new groups were added to a role, the head count may have exceeded the limit. Passing the cap switches the access off for all holders, and it remains off until the number falls back within the cap. This rule applies to the Red Team Access and Specialized Access tiers of Anthropic's Cyber Verification Program, the program for verified security professionals.